Which agents have already been created? In Claude Managed Agents, a single cURL request with no payload answers that question. Because the feature is in beta, `anthropic-beta: managed-agents-2026-04-01` goes along with the API key, version and content type headers shared by most Managed Agents calls. The request to make is `GET https://api.anthropic.com/v1/agents`.

```bash
HEADERS=(
  -H "Content-Type: application/json"
  -H "x-api-key: $ANTHROPIC_API_KEY"
  -H "anthropic-version: 2026-10-21"
  -H "anthropic-beta: managed-agents-2026-04-01"
)

curl https://api.anthropic.com/v1/agents "${HEADERS[@]}"
```